# Note to a new teammate: when our recovery switch is the wrong tool

You've seen that our Claude API client, which calls `claude-opus-5-5`, recovers from the 400 error "The block is bound to a different conversation" by sending `thinking.block_binding.prefix_mismatch_behavior: "drop_block"` with the beta header `anthropic-beta: thinking-binding-controls-2026-08-01`. The error means that something ahead of a thinking block changed after Claude wrote the block, and the setting tells the API to drop the invalid thinking. There are three situations where you should edit the history yourself.

The first follows a deliberate removal. Once a secret, personal data, or injected text has been taken out of a history, don't use `"drop_block"`: the request would succeed, but the thinking would remain in the history we store.

The second is a request with thinking off, meaning type `"disabled"` or `"between_tools"`. Because `"drop_block"` needs type `"adaptive"`, sending it would switch thinking on and add output tokens.

The third is any place where you can't send the setting at all.

For the manual repair, the error's advice to "remove the block" understates the job. Delete only that block, and the same error returns naming the next invalid one. Do this:

1. Delete the named block together with each `thinking` and `redacted_thinking` block that comes after it.
2. If the history includes `role: "system"` messages, or two neighboring messages with the same role, delete all `thinking` and `redacted_thinking` blocks wherever they are.
3. Leave all other blocks as they were, and send the request again.
4. Never restore the deleted blocks on a later turn.